**Q: I got a spend chart from Claude's analytics chat, but now I want it narrower. Do I have to open a new chat and retype the whole question?**

No. Analytics chat, the Enterprise plan tool for asking Claude about your organization's usage, keeps context within a conversation, so a short follow-up is enough. To refine the result, ask "what about just last week?" To drill in, try "break that down by product." You can also pivot to a related metric without starting over. After any chart, phrases like "now compare that to last month" or "show me just Claude Code" will refine the result in place.